A sales manager asking "how's my team doing", or an admin reporting across several teams, may want rep activity, adoption and play activity from Common Room. Those questions, along with 1:1 prep, coaching flags, trends and converting a report list into a segment, belong to the manager-report skill. It ships in the Common Room plugin, a partner-built entry in the anthropics/knowledge-work-plugins GitHub repository. Questions that connect the activity to pipeline, meetings or revenue go to a different skill, roi-attribution.